Tomás, a real estate assistant, begins every browser task by typing "check with me before you click anything," and on dull jobs he types the opposite. He'd like a setting instead of a sentence.

Claude in Chrome, available on paid plans (Pro, Max, Ultra, Team, and Enterprise), has three permission modes that control what Claude can access and do. Tomás picks one from the drop-down menu on the chat input, in the extension side panel or in Claude Desktop:

- **Manually approve (Manual):** Claude asks before each action.
- **Automatically approve (Auto):** Claude keeps working, reviews each action for safety, blocks what it determines to be unsafe, and asks when needed.
- **Skip all approvals (Skip):** nothing checks actions automatically, and Claude asks only before connector tools set to "Always ask." It is meant only for tasks where he completely trusts everything involved.